Claude for Excel and Claude for PowerPoint can be accessed by organizations in two ways. One is with a Claude account. The other is to route traffic through an existing LLM (large language model) gateway to Claude models running on Amazon Bedrock, Google Cloud's Vertex AI, or Microsoft Foundry. Anthropic presents this deployment flexibility as meeting customers "where their compliance posture already lives."